**`params._meta` has a `traceparent` on some of the calls my MCP server gets from Claude and not on others. What's the rule?**

The Claude API includes the W3C `traceparent` when at least one of two conditions holds:

1. Your request to the API carries a `traceparent` header.
2. A telemetry destination, the OTLP endpoint configured to receive API spans, receives that request's spans.

For the calls that lack the value, check whether the original request had the header and whether an enabled destination covers its workspace. The rule is the same for both ways of connecting a server: the Messages API's MCP connector and the Managed Agents MCP connector. A header with its sampled flag off still counts, and the API passes it along with the flag kept.